**I'm poking around Claude Desktop's data folder and see directories like `9f8e7d6c/`. How do I tell which conversation one belongs to?**

In Claude Desktop on third-party (3P), each task or Chat conversation that runs on the device has a `local_<uuid>.json` file and a working directory beside it. Both are under `local-agent-mode-sessions/` in the application-data directory. A new session's working directory is named with the first eight characters of the UUID:

```text
local_9f8e7d6c-5b4a-4c3d-9e1f-0a1b2c3d4e5f.json
9f8e7d6c/
```

Look in the same directory for the JSON file whose UUID starts with those eight characters. Some working directories are named `local_<uuid>/` instead. That happens when the eight-character name is already in use, or when an earlier version of Claude Desktop created the directory.